**Why RAG suits classification with Claude**

Retrieval-augmented generation (RAG), as applied in the Claude Cookbook classification guide, adds similar training tickets to the prompt for each new ticket. The guide, whose classifier runs on Claude Haiku 5.5, gives three reasons this works well for classification. Similar past examples help Claude distinguish categories that are semantically close. Few-shot learning, where the model learns from a few examples in the prompt, improves accuracy without fine-tuning. Retrieval is also dynamic, so every query receives the examples most relevant to it.